**Q: If I set `betas` on the `anthropic_beta_bedrock_memories` data source, that replaces the default beta header, so I need to add the managed agents value back myself. Correct?**

No. In the Anthropic Terraform provider, the `betas` argument of `anthropic_beta_bedrock_memories` adds values and replaces nothing. It is an optional list of strings, and each value is sent in the `anthropic-beta` header. The value `managed-agents-2026-04-01` is always sent, whether or not you set the argument, and the provider's own `betas` are sent too. The header therefore carries three groups of values: `managed-agents-2026-04-01`, whatever `betas` the provider has, and whatever you list on the data source. You do not need to repeat `managed-agents-2026-04-01` in your list.